To keep legacy settings from staying cached and to refresh their experience, everyone in a Claude Enterprise organization should sign out and sign in again after Anthropic finishes converting Standard and Premium seats to usage-based ones. That includes the Primary Owner and Owners as well as Users. This step follows a period of disruption during which people may not be able to reach Claude at all, an expected part of the Claude Enterprise seat migration.